Latency doubled for some users of a tabletop-game rules assistant and never recovered within their chats. The cause is a retry wrapper: on a 400 it removes Claude's reasoning from a temporary copy of the history, resends, and discards the copy.

The 400 comes from preserved thinking's prefix check on the Claude API, which can refuse a replayed `thinking` block when the conversation before it has changed. The wrapper's strip is unrecorded. The stored history still holds the refused blocks, so the next turn sends them again and fails again, on every turn for the rest of the conversation.

The strip has to be deterministic and recorded. The app applies a fixed rule for which blocks are removed, saves that decision with the conversation, and builds every later request from the stripped history, so the refused blocks are never resent.